**I keep local copies of memories. Do I have to download the whole text each time just to see if one changed?**

You don't. Every `BetaManagedAgentsMemory` object from the Claude API's beta memory endpoints has `content_size_bytes` and `content_sha256` set, whichever view you request. Only `content`, the document's text, becomes `null` under `view=basic`. That lets you spot a change from the size and hash alone. Save `content_sha256` with your copy, then check with the basic view:

```
GET /v1/memory_stores/{memory_store_id}/memories/{memory_id}?view=basic
```

When the hash differs from the one you saved, repeat the call without `view`, since Retrieve a Memory defaults to `full` and will return the new text.